`inference.thinking_binding` on a self-hosted Claude Managed Agents server sends the `thinking.block_binding` field and the `thinking-binding-controls-2026-08-01` beta. Where it is off or unavailable, models that omit thinking text by default lose their earlier reasoning, and no error is raised. Two cases call for changing the default. Turn it on for the `gateway` provider when your model gateway forwards the field and the beta. Turn it off when turns fail because the provider or gateway refuses either one. Some refusals don't fail the turn, since the server resends the call without both.